**Preparing a non-macOS host before starting a Managed Agents worker**

A self-hosted worker for Claude Managed Agents, the Claude API beta, needs somewhere writable to place the memory stores it downloads. That location must exist ahead of the worker's launch, with write access for the worker's user account. One command line creates the directory and assigns ownership on any supported host except macOS:

```bash
sudo mkdir -p /mnt/memory && sudo chown "$USER" /mnt/memory
```

The directory it prepares, `/mnt/memory`, is the parent of every store's own directory.